**Vault writes from a C# tool: two 403 wordings, what's the difference?**

My C# tool runs in a Claude Managed Agents `limited` cloud sandbox and manages vaults and vault credentials. Both failures start alike, then diverge.

**Answer:** The ending tells you what triggered the refusal in Managed Agents (beta):

- `Requests sent from a sandbox with restricted network access are not allowed to use this endpoint.` with status 403 covers requests that create or update a vault or vault credential.
- `Requests sent from a sandbox with restricted network access are not allowed to set` and what follows marks a vault credential request rejected for what it put in `Auth`. That's the C# and Go spelling; elsewhere it's `auth`.

Both come from the Claude API, so editing `AllowedHosts` won't help. Move these vault calls out of the sandbox.